To limit what an app can bill them each month, a customer types a whole-dollar US amount into a blank field while approving the app. Passing over that step takes two actions: clicking **Continue without a limit** and confirming. This happens in Linked billing, the beta Claude API feature that has a customer's Claude organization pay for an app's usage, on the approval screen titled **Set a monthly spend limit**.